One file, two tools and both transports make up the complete example in the SDK v2 guide for Node/TypeScript MCP servers in Anthropic's mcp-builder skill. The server uses stdio by default and Streamable HTTP when `TRANSPORT=http`. A developer looking for pagination, the response character limit, or the choice between Markdown and JSON output will find them in the tool `example_search_users`. The use of an `outputSchema` to declare a tool's structured output appears in the other tool, `example_get_user`.